The `ant` CLI worker does not mount memory stores in a Claude Managed Agents self-hosted sandbox, and neither do the C#, Java, PHP, Ruby or Rust SDKs. Mounting is handled by `EnvironmentWorker` in the Python, TypeScript and Go SDKs, which downloads a working copy of each store and syncs it. Even with one of those three SDKs, self-hosted memory stores are unavailable on Claude Platform on AWS and Claude Models on Google Cloud (Anthropic managed).